**The seven IAM roles behind an EFS customer-held S3 bucket**

Enterprise Frontier Safeguards (EFS) on Claude Platform can use an Amazon S3 bucket held by a customer. Anthropic reaches that bucket through AWS IAM roles that a CloudFormation template creates. There are seven, one for each purpose: ingest, read, maintenance, media-erasure, verify, transcripts and review. All names follow one pattern, `anthropic-efs-${RoleDigest}-<purpose>`, so the review role is `anthropic-efs-${RoleDigest}-review`.

Anthropic publishes a copy of the template so that each role's full policy can be studied. That copy is for review only. The customer runs only the file supplied by the **Connect storage** dialog box.

Two of the roles have limits that show how access is divided:

- **Transcripts role.** Anthropic writes transcripts under `transcripts/` through it, and lists and permanently deletes them there. It cannot read a transcript.
- **Review role.** Anthropic writes, reads and lists cases in `review-cases/`, writes to `review-summaries/` and `review-notices/`, and reads and lists the customer's responses in `review-responses/`. It cannot read a transcript, and it cannot write, change or delete a response.

The stack reports what it created through its outputs. `BucketName` gives the bucket, `BucketRegion` the region of the bucket and key, and `KeyArn` the KMS key that encrypts the bucket. `TemplateVersion` has the value "2". One ARN output exists for each role: `IngestRoleArn`, `ReadRoleArn`, `MaintenanceRoleArn`, `MediaErasureRoleArn`, `VerifyRoleArn`, `TranscriptsRoleArn` and `ReviewRoleArn`.